Noor, the only developer at a nonprofit, has written a dozen plain-English rules telling Claude Code what to permit and refuse when it works without asking. Some overlap, a few are vague, and routine tasks are being blocked. She has no colleague to proofread them.

Claude Code can review them for her. Her rules configure auto mode, where a classifier reads prose entries as natural-language rules and checks tool calls in place of routine permission prompts. From her shell she runs:

```bash
claude auto-mode critique
```

The command gives AI feedback on her custom `allow`, `soft_deny`, `hard_deny`, and `environment` entries. It flags entries that are ambiguous, redundant, or likely to cause false positives, meaning blocks on actions that were fine. With the feedback in hand, Noor can reword the flagged entries in `~/.claude/settings.json` and run `claude auto-mode config` to see the four lists with her settings applied.